An HR coordinator keeps a spreadsheet of recipient addresses for a Zoom bot that sends onboarding reminders. Some cells are blank or mistyped, and the developer helping her wants a quick shape check on each entry.

Zoom chatbots address recipients by JID, an identifier that looks like `v1abc123xyz@xmpp.zoom.us`. The chatbot example in the Zoom plugin, a partner-built Claude plugin in the anthropics/knowledge-work-plugins repository, provides `isValidJID` in `utils/validation.js`:

```javascript
function isValidJID(jid) {
  if (typeof jid !== 'string' || !jid.trim()) return false;
  return /^[^@\s]+@[^@\s]+$/.test(jid);
}
```

The first line rejects non-strings and strings that are empty or only whitespace. The regular expression then requires two parts joined by a single @ sign, with no whitespace and no further @ in either part. An entry with a space or two @ signs returns `false`. The helper tests only the format of the JID.